A developer building a travel-booking assistant wants it to read photos of paper itineraries, reply in Spanish or Japanese, and call a flight-search function. She expects to need a separate model for each job and starts sketching a pipeline of three vendors.

On Claude Platform, one model from the latest lineup covers all three needs. That lineup has four members: Claude Fable 5.2, Claude Opus 5.6, Claude Sonnet 5.6 and Claude Haiku 5.5. Each of them accepts text and image input, produces text output, has multilingual capabilities, and supports tool use.

Because those capabilities are shared, they don't decide her choice among the four. She can send the itinerary photo to whichever model she picks and choose on reasoning needs, latency and price. Her replies will be text, which suits a chat assistant.